**Q: Best use cases for S&P Global - Adaptive Retrieval?**

The Claude marketplace listing for the S&P Global - Adaptive Retrieval plugin names three: it calls the solution ideal for deep research, multi-step analysis and autonomous agent workflows. That is the listing's own characterization of the product. The three uses match the plugin's stated design, which targets open-ended, complex workflows where the data path isn't predefined. In such workflows the user submits a natural language query, and the system routes across S&P Global data sources, generates the queries and assembles cited results automatically.